**Claude Code has run into a quota problem on our Google Cloud project. Where do I look at the limits or ask for more?**

Go to the Google Cloud Console. When Claude Code reaches Claude through Google Cloud's Agent Platform (Claude Models on Google Cloud, Google managed), the Cloud Console is the place to check your current quotas and to request a quota increase. On this service Google operates the Claude models and you sign in with Google Cloud credentials instead of an Anthropic API key. If you have more than one project, `/status` in Claude Code shows the project ID in use on its GCP project line.